To have something of your own run when a Claude Code session starts or just before a tool call, you define a hook. The action can be a command, a prompt, an agent, an HTTP request, or an MCP tool. Definitions go under the `hooks` key in `~/.claude/settings.json`, `.claude/settings.json`, `.claude/settings.local.json`, or an organization's managed settings, and Claude Code merges them across all four. With the key left at its unset default, nothing runs.